**`serveStdio` and protocol revision negotiation**

`serveStdio`, the TypeScript Model Context Protocol (MCP) SDK function that serves a server over stdio, negotiates the protocol revision with each client that connects. As a result, a single server answers clients speaking the 2026-07-28 revision as well as clients that still open with the 2025-era `initialize` handshake. It is given a factory function that returns an `McpServer`, as in `serveStdio(buildServer, { onerror })`, and that one factory covers both protocol eras.